**Q: I'm an Owner on Claude Enterprise. I've added a connector and scoped it to a group. Can I link everyone's accounts for them so it just works?**

By default, no. The last of the three connector gates, the member gate, belongs to the member: each person connects their own account, which authorizes Claude to act as them in that application. An admin cannot take that step on their behalf. Until a member connects, the connector is granted to them but unusable, which means you can't guarantee it is actually live for the group you scoped it to. Most organizations find that arrangement workable. Enterprise-managed authorization closes the gap by provisioning access centrally through your identity provider, though only for connectors whose provider supports it.